At a young startup, Lucía's team tested its incident playbooks on past outages and failed. There are few outages left to test on, and a teammate suggests accepting a lower score or reusing the same cases.

The `oncall-setup` skill in Anthropic's oncall-kit rules out both ideas. Passing Phase 3 (Validate) takes at least 70% correct or partially correct diagnoses and zero harmful ones, and the skill says "Never lower the bar." On a fail, Claude applies the proposed playbook diffs with human review and re-runs with fresh holdouts, meaning resolved incidents kept aside for testing. A thin-history team that exhausts its holdouts does not re-test on incidents the playbooks have now seen. It goes to shadow instead, with the alert-watch routine in review-only mode. Lucía's team would take that route once its fresh cases run out.